Choose programmatic tool calling (PTC) over standard tool use on the Claude API in two situations. One is a task that needs many sequential tool calls, since standard tool use spends a round trip on each. The other is a task whose intermediate results are large and should be filtered before they hit the context window. PTC handles both by having Claude write a script, run in the code execution container, that calls the tools and returns only its final output.